**Q: PHP here, with a Rust service next door. Do both need custom header code to get Claude beta features working through the SDKs?**

Neither does. The Claude client SDKs send the `anthropic-beta` header for you once you call through the beta namespace and supply the beta names. PHP reaches that namespace as `$client->beta` and passes names in `betas`. Rust reaches it as `client.beta()` and adds a name with `.add_beta()`.

The other languages follow the same idea with their own spelling. Java calls `client.beta()` and adds names with `.addBeta()`. C# and Go use `client.Beta` together with `Betas`. The default form, seen in Python, is `client.beta` with `betas`. Each feature's documentation states the exact name to pass.